**When custom messaging is available in a Zoom Video SDK session**

Knowing when a Linux application can exchange custom messages with other Zoom participants comes down to session membership. The connection is made automatically on `joinSession()`, and readiness is signalled by `onCommandChannelConnectResult(true)`. From that point the application sends with `sendCommand` and receives through `onCommandReceived(sender, command)`, until the participant leaves the session and the connection drops. The Zoom plugin in anthropics/knowledge-work-plugins documents this sequence as the lifecycle of the Video SDK command channel.